**`client.messages.create` with adaptive thinking on Claude Sonnet 5.5**

The Python SDK method `client.messages.create` sends a Messages API request, and on Claude Sonnet 5.5 it takes two thinking-related arguments. `thinking` selects adaptive thinking, where the model decides how much to reason, and `"display": "summarized"` returns a summary of that reasoning as text. `output_config` carries the effort level, which steers how hard the model thinks.

```python
import anthropic

client = anthropic.Anthropic()
messages = [{"role": "user", "content": "Explain quantum computing."}]

response = client.messages.create(
    model="claude-sonnet-5-5",
    max_tokens=16000,
    thinking={"type": "adaptive", "display": "summarized"},
    output_config={"effort": "high"},
    messages=messages,
)
```